The Claude for Healthcare plugin, kept in the anthropics/healthcare repository on GitHub, contains ten skills, which are procedures that Claude reads. In alphabetical order they are clinical-note-extract, clinical-trial-protocol, contracts, doc-extract, fhir, fhir-developer, fraud-detection, icd10-cm, prior-auth and procedure-coding. All ten ship inside the one `healthcare` plugin, and the README lists them in a table headed "What's inside."